`Shims.cs` (at `src/Anthropic/Shims.cs`) is the file in the Anthropic C# SDK, anthropics/anthropic-sdk-csharp, that lets `required`, `init`, `[NotNullWhen]` and similar features compile on netstandard2.0. The other packages in the repository pick it up by compile-linking the file, that is, including it in their own compilation. CLAUDE.md warns that a project which doesn't link `Shims.cs` doesn't have these features on that target.